**Two rules for `context_management` around on-demand compaction**

`context_management` is the Claude Messages API field for threshold compaction and context editing. On-demand compaction (beta `compact-2026-09-04`, select models), where the application itself requests a summary, restricts it in two places.

First, a request can't hold `context_management` together with this parameter:

```json
{ "compaction": { "type": "summarize" } }
```

Second, threshold compaction, identified as `compact_20260112`, can't run on a request that carries a signed `compaction` block, which is the summary returned by an on-demand request and sent back on later turns.